**Citation tagging in Litigation Legal drafting skills**

The drafting skills in the Litigation Legal plugin for Claude Cowork, `/brief-section-drafter` among them, attach to every citation a tag naming the research source it came from. Anything drawn from model knowledge alone is flagged `[verify]`. These markings tell the user which points need confirmation before anyone relies on the memo.